**Q: My repo is one plugin at the top level, plus a marketplace file whose only entry has `./` as its source. I zipped it and uploaded it to Claude for Government, but nothing was added. Why?**

A marketplace listing entry whose source is the archive root itself, `./`, is not supported in Claude for Government and adds nothing. A marketplace archive is a file that holds several plugins, and it expects each plugin in its own subdirectory, with the listing pointing at those subdirectories.

Since your repository is laid out as a single plugin with its own marketplace file, remove the marketplace file and upload the repository as one plugin through **Add plugins** on the **Plugins** card.